**`toolset_name` on every batch result**

`toolset_name` appears on each `tool_result` that answers a batch (several calls in one turn) of Claude's browser use tool (`browser_toolset_20260801`). All results travel in the next `user` message, one for every `tool_use` block. Brief text is enough for a successful action:

```json
{
  "type": "tool_result",
  "tool_use_id": "toolu_01D7FLrfh4GYq7yT1ULFeyMV",
  "toolset_name": "browser",
  "content": "Clicked element ref_3."
}
```

These rules match the computer use tool's batch contract, with two exceptions: the halt text for skipped calls and what a successful result's `content` holds.